An administrator who wants to see how much each project in the organization is used, measured in messages, distinct users and distinct conversations, can get those numbers project by project from the Claude API. Access is limited to organizations on a Claude Enterprise plan, and the request needs an API key that carries the `read:analytics` scope. The request is an HTTP GET to the path `/v1/organizations/analytics/apps/chat/projects` on `https://api.anthropic.com`. This beta endpoint is named Get Chat Project Usage.